A music journalist's assistant builds a graph from old magazine articles and worries that two different people named Armstrong will end up as one node. Names alone can't separate them. The extraction prompt in the Claude Cookbook guide "Knowledge graph construction with Claude" prepares for this at the first stage, when `claude-haiku-5-5` reads each document:

```text
- For each entity, write a one-sentence description grounded in this document. These descriptions are used later to disambiguate entities with similar names.
```

The sentence is stored in the `description` field of the Pydantic `Entity` model. Later, `claude-sonnet-5-5` clusters names during entity resolution and reads these descriptions as context. "Armstrong — first person to walk on the Moon" and "Armstrong — jazz trumpeter" share a name but should not merge, so the assistant should keep the description field.